A capture-the-flag training site, written in Rust, records each response from Claude Opus 5.6 in an instructor dashboard. The request lets another model step in after a decline, and the instructor wants to know where that handover happened.

The Claude API marks it in the content. With server-side refusal fallbacks, a beta feature in which the API retries a refused request on a fallback model, `message.content` can hold a `fallback` block. The Rust SDK, also in beta, identifies that block through `kind()`:

```rust
let message = client.beta().messages().create(params).await?;
for block in &message.content {
    if block.kind() == "fallback" {
        println!("Handover point");
    }
}
```

Thinking and tool calls positioned before this block came from the model that refused, so the dashboard can label them that way. Remove those blocks before calling `tool_uses()` or `add_message()`, and keep the `fallback` block itself.